`onHold` and `holdReason` are the TypeScript, Java and PHP names for two fields stored with a connection's tokens in Linked billing refresh code (Claude Platform OAuth, beta). C# and Go call them `OnHold` and `HoldReason`, and Python uses `on_hold` and `hold_reason`. A connection ties a customer's Claude organization to one of your user profiles, and a hold means that its refresh token might have been used. When a suspension ends, read the reason first. Clear the hold only if the reason is `invalid_grant`.